An infrastructure engineer at a video-streaming service is about to ask for a freeze on hand-made edits to Claude's Slack settings. The toggle's label worries him: **API / Terraform read-only mode** sounds as if it would block his Terraform runs. He starts drafting a branch in the pipeline to skip writes whenever the freeze is active.

That branch is unnecessary. Despite its label, Claude Tag read-only mode limits people working in claude.ai and Slack. It places no limit on the Claude Tag API or on Terraform. Every endpoint of the API responds the same way whether the mode is on or off, so his configuration can keep setting instructions, the model and other values exactly as before.

He can leave the pipeline unchanged and ask an organization owner to enable the setting. The Claude Tag API is in beta, for Claude Enterprise organizations only.